A product designer named Mateo has just installed a colleague's Claude Code plugin. The colleague told him it has a skill called `hello`, so he assumes the command is that one word after a slash, and he wonders whether that is all there is to type.

In Claude Code, every plugin skill's name carries the plugin's name as a prefix. Mateo's plugin is `my-first-plugin`, so the command joins the plugin name and the skill name with a colon. He starts a session and enters:

```text
/my-first-plugin:hello
```

Claude greets him in reply. The prefix is the plugin's name, not the name of the marketplace, the catalog he installed it from. If he forgets which skills a plugin loaded, running `claude plugin details my-first-plugin` in his shell shows them under `Component inventory`, here as `Skills (1)  hello`.